A few hundred cheap rounds of drafting, fixing and saving were needed before agent-written drafts sounded like their human reviewer. Each correction and past interaction went into a knowledge base that all the agents can read and write, and Claude drew its context from there, so the knowledge base counted for more than the prompt. A single description of the job, followed by corrected drafts that Claude retains, replaces a detailed prompt on each occasion. These lessons come from Anthropic Japan's Shahboz Ibragimov and his Nakama fleet on Claude Managed Agents.